**Troubleshooting: an MCP client is not receiving change notifications**

*Applies to:* clients and servers implementing Model Context Protocol (MCP) specification revision 2026-07-28.

*Symptom.* The client expects to hear about list changes or resource updates, but none arrive, or they stopped arriving.

**Check 1: Did the client subscribe?** Change notifications come through the Subscribe and Notify pattern. The client has to send a `subscriptions/listen` request, and the server's reply is a long-lived stream. That stream carries the notification types the client requested, so confirm that the missing type was among them.

**Check 2: Was the subscription acknowledged?** After `subscriptions/listen`, the server sends `notifications/subscriptions/acknowledged`. The stream then stays open, and the `notifications/*` messages that follow are tagged with a `subscriptionId`. Look in the message log for the acknowledgment first and the tagged notifications after it.

**Check 3: Was the channel lost?** This check matters when notifications arrived at first and then stopped. Stream state is scoped to the `subscriptions/listen` request. If the underlying channel is lost, the fix is on the client side: it re-issues the `subscriptions/listen` request.

**What to rule out: the choice of transport.** A transport is what moves MCP's JSON-RPC messages between client and server. In this revision every transport carries all of the core message patterns, Subscribe and Notify included, and transports differ from one another only in how messages are framed and delivered. The protocol has no transport that lacks subscriptions by design.